More coherent and more actionable sales strategies were what mattered most in one company's comparison of AI models. That higher quality, in the view of the company's Head of AI, made Claude the winner for helping reps strategize how to approach target accounts. The judgment belongs to Ves Stoyanov of Tome, who is quoted in an Anthropic customer case study that leaves the Claude model version unnamed.